`client.Beta.Organization.Analytics.UserUsageReport.List`, a beta method in the Anthropic Go SDK (anthropic-sdk-go), fetches the user usage report for an organization. It maps to GET /v1/organizations/analytics/user_usage_report and expects a context followed by a query of type `anthropic.BetaOrganizationAnalyticsUserUsageReportListParams`. Its first return value is `*pagination.ReportPageCursor[anthropic.BetaAnalyticsUsageUsersItem]`, and its second is an error.

```go
client.Beta.Organization.Analytics.UserUsageReport.List(ctx context.Context, query anthropic.BetaOrganizationAnalyticsUserUsageReportListParams) (*pagination.ReportPageCursor[anthropic.BetaAnalyticsUsageUsersItem], error)
```